**From idea to specification: the first three phases of /plugin-dev:create-plugin**

`/plugin-dev:create-plugin` is the end-to-end command in the plugin-dev toolkit (anthropics/claude-plugins-official on GitHub) for building a Claude Code plugin. It carries a plugin from initial concept to tested implementation by understanding requirements, designing components, clarifying details, implementing to best practices, validating and testing. The first three phases cover the planning, and each one ends at a point where the user is consulted.

**Phase 1, Discovery.** Two paths lead to the same result. When the command's arguments already make the purpose plain, Claude is to summarize it and name the plugin type, such as integration, workflow, analysis or toolkit. When they do not, Claude asks four things: which problem the plugin solves, who will use it and when, what it should do, and whether any similar plugins can serve as a reference. On both paths Claude checks its understanding with the user before moving on. The output is a clear statement of purpose and target users.

**Before Phase 2.** Claude must load the plugin-structure skill with the Skill tool, so that it understands the available component types.

**Phase 2, Component Planning.** For each type needed, Claude works out the number, the job of each one, and rough triggering or usage patterns. The plan goes to the user as a table with the columns Component Type, Count and Purpose, and the user confirms or adjusts it.

**Phase 3, Detailed Design & Clarifying Questions.** The command marks this phase "CRITICAL" and adds "DO NOT SKIP." Claude lists what remains underspecified in each planned component, groups the questions with one section per component type, and waits for replies before any implementation begins. The result is a detailed specification for each component.